Getting from a plain-English request to Spark SQL is one task that Oracle addresses with a Claude Code plugin for Oracle AI Data Platform (AIDP). In the words of the plugin's marketplace listing, it "Discovers your catalog into a grounding cache, turns plain English into accurate Spark SQL". The plugin making this claim is the Oracle AI Data Platform Workbench Engineer Agent, a 37-skill agent.